**I ran Claude Opus 5 through the Batch API to save money and ran Claude Sonnet 5 with standard calls. Can I put the two totals side by side?**

Not as they stand. The Batch API, which processes requests asynchronously, runs the same models at half the price on input and output tokens, so your Opus 5 total carries a discount that your Sonnet 5 total lacks. Batch rates and standard rates shouldn't be mixed in one comparison.

Choose one basis and apply it to both: work out every model's cost at batch rates, or every model's cost at standard rates. Then divide each model's run cost, the sum of all its calls, by the number of tasks it completed, and compare the models on that cost per completed task.